The Agent Proxy URL is the address of Claude Code's self-hosted Agent Proxy that a runner receives from the `spawn-runner` hook or from the runner's image. It must start with `https://` and contain no user name or password. It can't be combined with `--proxy-authorization-command` or `--proxy-authorization-file`. When a runner exits at start with an error about this URL, fix the URL, remove those two flags, and make sure the runner meets the runner requirements.